**Coming back to a finished thread**

On Monday, Claude built a headcount chart for Wen, an HR partner, in a Slack thread. Later she wants the same chart split by region. Assuming the earlier job is closed for good, she starts writing a new message that repeats all the background.

She can reply in the old thread instead. After a Claude Tag session posts its result, a quiet period follows. During it, the sandbox, which is the temporary environment where Claude did the work, is released, while the Slack thread persists. A new reply in that thread rebuilds the sandbox and starts the working loop again.

Wen writes "split this by region" under the chart. Claude gets a rebuilt sandbox for that thread, reads the thread as every session does, and posts the new result there.